Ten thousand bytes is where a long tool input or a single text entry of a tool result stops by default, and a request can raise that to roughly 1 MiB. The cap matters for files too, because their contents show up only via tool calls, and only when they are text. Other content is handled by family: sessions on users' machines show a placeholder, and cloud sessions drop it. These rules describe local and remote session transcripts in the Claude Enterprise Compliance API.